The `_request_id` property gives Python callers of the Claude API the ID of the request that produced a response. The Anthropic Python SDK fills it from the `request-id` HTTP response header, and every response object has it. Its name begins with an underscore, yet the property is public and application code may read it.

```python
import anthropic

client = anthropic.Anthropic()
message = client.messages.create(
    model="claude-opus-5-6",
    max_tokens=1024,
    messages=[{"role": "user", "content": "Suggest a name for a bakery."}],
)
print(message._request_id)  # req_018EeWyXxfu5pfWkrYcMdjWG
```